A developer building a recipe-planning app in Python keeps mistyping keys in the message dictionaries she sends to Claude, and she finds each mistake only after running the code. She also keeps a browser tab open to remember which fields a reply has.

The Anthropic Python SDK already carries type information that her editor can use. Nested request parameters are TypedDicts, which are Python dictionaries with declared keys and value types. Responses come back as Pydantic models. Because both directions are typed, the editor offers auto-complete and shows documentation as she writes.

To have VS Code flag type errors, so that bugs surface earlier, she changes one setting: `python.analysis.typeCheckingMode` gets the value `basic`. With that set, type errors in her calls to `client.messages.create(...)` appear in the editor.